**Giving a new EFS customer a project of their own**

Two end customers on Enterprise Frontier Safeguards (EFS) need two Amazon Bedrock projects and two user profiles, because a platform must never hand either object to another end customer. For a customer called Example Co, the platform makes a dedicated project, then saves the returned ID and ARN, which the linking steps require. The AWS CLI command is `aws bedrock create-project`, run with the retention mode `aws_review`:

```bash
aws bedrock create-project --name example-co \
  --data-retention mode=aws_review --region us-east-1
```